# Session boundaries in Claude Code: time limits and identity

A Claude Code session ends in more ways than quitting. Exiting, running `/clear`, and switching to another session through the interactive `/resume` command are all covered by the time budget for SessionEnd hooks, the hooks attached to the end of a session.

## The time budget

SessionEnd hooks get 1.5 seconds by default. Claude Code raises that figure on its own to match the highest per-hook `timeout` found in settings files, stopping at 60 seconds. A hook in a settings file whose `timeout` amounts to 10 seconds therefore lifts the budget to 10 seconds. The same timeout on a hook supplied by a plugin leaves the budget where it was.

The environment variable `CLAUDE_CODE_SESSIONEND_HOOKS_TIMEOUT_MS` overrides the budget and takes milliseconds. Its value has a second role: any hook with no `timeout` of its own uses it as its timeout.

```bash
export CLAUDE_CODE_SESSIONEND_HOOKS_TIMEOUT_MS="5000"
claude
```

## The session ID

Processes launched by Claude Code learn which session they belong to from `CLAUDE_CODE_SESSION_ID`. It is set without any configuration in subprocesses of the Bash and PowerShell tools, in hook command subprocesses, and in stdio MCP (Model Context Protocol) server subprocesses. Bash, PowerShell, and hooks see a value that matches `session_id` in the hook JSON input, and `/clear` updates it.

Stdio MCP servers behave differently, because such a subprocess retains whichever ID it was spawned with. Starting with `--resume <session-id>` gives the server the resumed ID, in agreement with hooks and Bash. Starting with `--continue`, or with `--resume` and no explicit ID, may give it the initial startup ID instead. A tool that joins hook records with MCP server records by session ID has to allow for that mismatch.